**`read:plugins` or `write:plugins` for marketplace validation**

Either `read:plugins` or `write:plugins` on an Enterprise Admin API key allows calls to `validate_repository` and `validate_archive`, the Plugins API endpoints that check plugin marketplace content for a Claude Enterprise organization. A key whose only scope is `read:org_audit` or `read:compliance_org_data` is not sufficient. For rate limiting, each validation is treated as a read, and on top of that the pair shares a cap of 10 validations per minute for the organization. Running a validation leaves no entry on the Activity Feed.